A seed-catalog tool turns supplier notes into structured records over many turns. Its developer is tired of maintaining the code that resends everything when the server loses the conversation.

For Claude API message threads (beta, header `message-threads-2026-08-12`), the SDK thread helper covers this case. When a continue request returns `thread_not_found`, the helper sends the replay, a new create request with the full conversation, once by itself. It leaves out the `cache_control` breakpoints of earlier turns when it does.

One case still needs the developer's attention. On models later than Claude 5.5, a response that doesn't match the schema can stop with `schema_enforcement_failed`, and the automatic replay can include it even though a replay should leave it out. After such a stop, don't run the tool calls or continue. If the helper's params end with that `assistant` message, remove it from `messages` before creating a new thread.